A field engineer services equipment at remote sites, where his laptop often has no network for days. He uses Claude Code plugins from a marketplace and wants the copy already on his machine to be kept when an update attempt can't reach the repository.

Claude Code 2.1.90 added an environment variable for this case:

```
CLAUDE_CODE_PLUGIN_KEEP_MARKETPLACE_ON_FAILURE
```

It keeps the existing marketplace cache, the locally stored copy of the plugin marketplace, when `git pull` fails. The changelog describes it as useful in offline environments, which is where a pull cannot complete. He sets the variable in the environment from which he launches Claude Code before leaving for a site, so a failed `git pull` leaves his marketplace cache in place.